**Code to print available slash commands in the Claude Agent SDK? Need both TS and Python.**

Inside the `query()` loop, watch for the system message whose subtype is `init`. TypeScript exposes the field directly on the message, while Python keeps it under `message.data`.

```typescript
import { query } from "@anthropic-ai/claude-agent-sdk";

for await (const message of query({
  prompt: "Hello Claude",
  options: { maxTurns: 1 }
})) {
  if (message.type === "system" && message.subtype === "init") {
    console.log("Available commands:", message.slash_commands);
  }
}
```

```python
import asyncio
from claude_agent_sdk import query, ClaudeAgentOptions, SystemMessage


async def main():
    async for message in query(prompt="Hello Claude", options=ClaudeAgentOptions(max_turns=1)):
        if isinstance(message, SystemMessage) and message.subtype == "init":
            print("Available commands:", message.data["slash_commands"])


asyncio.run(main())
```

In Python, remember to import `SystemMessage` from `claude_agent_sdk` for the `isinstance` check.